For an outside OIDC identity to receive an OAuth access token from Anthropic, something has to check match conditions, resolve a target and mint the token for it. Each token produced this way covers just one workspace, taken from those where the governing rule is enabled, and the caller picks it at exchange time when more than one qualifies. In the Claude API the authorization rule doing this work is a federation rule, which the beta API returns as `BetaFederationRule`.